**Q: One of our managers wants to let someone go for poor performance, and says it's been a problem all year. What will the termination-review skill ask about the file?**

Step 5 of the `termination-review` skill, in Anthropic's employment-legal plugin (claude-for-legal repository), is a documentation check aimed especially at performance terminations. It asks whether a paper trail exists, such as written warnings, a PIP or feedback documents, and whether that trail tells a consistent story. It also looks for anything in writing that contradicts the stated reason, such as a recent positive review, a bonus or a promotion.

Your manager's timeline raises what the skill calls the "why now" question: if this person has been underperforming for a year, what changed? The skill says the answer should be documented.